RailCore, the connector that answers Indian Railways questions in Claude, is independent. It is not affiliated with IRCTC or with Indian Railways. The connector cannot book, cancel or pay for tickets, so a traveller who looks up seats or fares with RailCore in a Claude conversation still books the ticket on IRCTC.